**`defer_loading: true` and the server's copy of each definition**

`defer_loading: true` tells the Claude API to hold a tool out of Claude's context window until tool search finds it. The request itself loses nothing: the `tools` array carries each deferred definition, complete, every time. The API has two server-side uses for them. It runs the search over those definitions, and it expands `tool_reference` blocks, the pointers to discovered tools, into full definitions. Tool search is available on Claude 4.5 and later models.